Finding out how much money a Claude API organization spent, and on what, means adding up a report field called `amount`, whose unit is cents: a total of 500 is $5. Group the report by model, cost type and token type, and cover the same range used for the token usage read.

```
GET /v1/organizations/analytics/cost
  group_by[]=model
  group_by[]=cost_type
  group_by[]=token_type
```

The request above targets the cost endpoint of the Usage and Cost Analytics API.